**When Claude Code does not allow the `claude-security` install**

If Claude Code does not allow the call that installs the `claude-security` shell command, Claude's instructions are to report that and to add that nothing was installed. The call in question is a single Bash command that runs the Claude Security plugin's `cli.py` script with the `--install` flag:

```bash
python3 "${CLAUDE_PLUGIN_ROOT}/scripts/cli.py" --install
```

Where it runs, Claude is directed to display what the script prints, as printed, and take no further action. These directions make up the body of `install-cli`, a skill in the Claude Security plugin for Claude Code.